`thinking_mismatch_allowed` marks a Claude API request on which the preserved-thinking prefix check was only recorded, an outcome that can occur when `prefix_mismatch_behavior` is unset. It is not a stable state to build on. The field's default varies by model and by surface, and a later request can receive a 400 instead. In production, choose a value explicitly, `"error"` or `"drop_block"` (the latter needs `adaptive` thinking), and then watch the result: monitor the entries or the 400s.